**How to tell that a skill list exceeded 200 names**

Returning over 200 different skill names from a bootstrap endpoint produces two signals in Claude for M365 deployed through third-party platforms. In the add-in, the list under Skills opens with a note giving how many skills the organization has and saying Claude can use just 200 of them. For admins, a warning goes to the OpenTelemetry collector at `{your_url}/v1/logs`, carrying `count` (different skill names) and `cap` (200), though it may not arrive for a new connection's setup call. That record reads `Bootstrap skill count exceeds cap — truncating`.